**Can someone paste a curl command that fetches my organization's info from the Claude API? I just want something to run in a terminal.**

Set `ANTHROPIC_API_KEY` in your shell, then call the Get Current Organization endpoint:

```bash
curl https://api.anthropic.com/v1/organizations/me \
    -H 'anthropic-version: 2026-10-21' \
    -H "Authorization: Bearer $ANTHROPIC_API_KEY"
```

The command has three parts. The URL `https://api.anthropic.com/v1/organizations/me` is requested with GET. The first `-H` sends the optional `anthropic-version` header with the value `2026-10-21`. The second `-H` passes your API key as a bearer token. This endpoint, which appears in the beta part of the Claude API reference, replies with a `BetaOrganization` object describing the organization associated with your key.